# Plotting a parameter sweep: axes and encodings

A parameter sweep runs one evaluation across a grid of models and inference settings, and each grid position is called a cell. The eval-audit-and-sweep skill, part of Anthropic's "Picking the Right Model" Code with Claude workshop, tells Claude to summarise such a sweep in three PNG plots that share one layout so they read as a set.

Pass rate (%) is always the y-axis. The x-axis is a per-task average that changes from plot to plot: output tokens in the first, agent cost in the second, and time to last token in the third. The token plot counts output tokens only. In multi-turn agents the repeated system prompt dominates the total token count, so plotting totals would collapse every cell into a narrow band.

Grid dimensions are carried by visual channels instead of text annotations. Colour identifies the model, with one colour per family. Line style shows extended thinking: solid when off, dashed when on. Marker size shows effort, with small, medium and large markers for low, medium and high. Points carry no text labels, since in practice several cells land on top of each other on at least one axis and the text collides.

Not every model fills the grid. In the skill's early-2026 grid, `claude-haiku-4-5` has no effort parameter, so Haiku appears as standalone points, one per thinking state, with their own legend entries. Redundant baseline cells are dropped, for example a model's "no thinking, no effort" point when its full effort line is already drawn. Each plotted value is the mean across trials, and error bars are left off unless the user asks for them.